A contributor wants a new public method in Anthropic's Rust client library to return a type from a third-party library she likes. Before she writes it, she checks whether outside types may appear in what users see.

The CLAUDE.md of anthropics/anthropic-sdk-rust answers this among its rules on what a release may change. The public API of the `anthropic` crate has types of six crates: `http`, `http-body`, `bytes`, `serde`, `serde_json` and `futures-core`. A type of any other crate appears only behind a Cargo feature.

If her type comes from one of those six, the method can expose it directly. If not, it has to sit behind a Cargo feature, and the same file says a new cargo feature gets a row in `src/lib.md`.